An MCP client talks to a protected MCP server over HTTP by attaching an access token to its MCP requests, and the exchange carries on while the token is valid. That token comes from the authorization server, sometimes accompanied by a refresh token. In the 2026-07-28 Model Context Protocol authorization flow, the client obtains it by sending the PKCE `code_verifier` and the `resource` parameter in what is called the token request.